**Q: I just want a curl command I can paste into my terminal to push a new version of my skill to the Claude API. What does it look like?**

Set `SKILL_ID` to your skill's identifier and `ANTHROPIC_API_KEY` to your API key, then call the beta Create Skill Version endpoint:

```bash
curl https://api.anthropic.com/v1/skills/$SKILL_ID/versions \
    -H 'Content-Type: multipart/form-data' \
    -H 'anthropic-version: 2026-10-21' \
    -H "Authorization: Bearer $ANTHROPIC_API_KEY" \
    -F 'files[]=@/path/to/file'
```

The key goes in an `Authorization: Bearer` header, and the upload goes in the `files[]` form field. Replace `/path/to/file` with your own path. The files you send must share one top-level directory with a SKILL.md file at its root. Claude Platform on AWS, Google Cloud (Anthropic managed) and Microsoft Foundry use different URLs and credentials.